# Why Long-Running Agents Need Context Engineering

An agent built on the Claude API carries a growing record while it works on a long task. User messages, the results returned by tools and the model's own reasoning all collect in the context window, which is the span of tokens available to the model. Left unmanaged, this growth ends in one of two ways: the agent runs into the token limit, or the developer starts paying for context that has stopped helping.

Quality can slip well before the limit arrives. Studies using needle-in-a-haystack style benchmarks identified an effect called **context rot**: the more tokens a context window holds, the less accurately a model recalls information from it. An agent with room left in its window may already be getting less out of each token than it did earlier in the task.

Anthropic's engineering blog on effective context engineering for AI agents describes this as a resource problem. Context is finite, and its marginal returns diminish. The discipline it recommends is to look for the smallest set of high-signal tokens that maximizes the likelihood of the outcome you want.

Several levers serve that goal:

- **Subagents** isolate a piece of work in a context of their own.
- **Programmatic tool calling** keeps large results out of the context window entirely.
- **Compaction** condenses the window's contents into a high-fidelity summary.
- **Tool-result clearing** removes old tool results that can be fetched again, while keeping the record of each call.
- **Memory** has the agent write notes to persistent external storage.

The last three all make the window more efficient, though in different ways, so they are easy to confuse. Telling them apart is what allows a team to match each one to the part of a workload that it actually improves.